**Output tokens shot up when I raised Claude's effort, yet the answer on screen looks the same size. Where did the extra tokens go?**

Check the thinking count, at `response.usage.output_tokens_details.thinking_tokens` in the Python SDK's Messages API response. Anthropic saw this pattern when sending one prompt at every effort level (the setting for how many tokens Claude spends on a response) on Claude Opus 5.5. The visible reply held at about 400–480 tokens from `low` through `max`, because the prompt itself fixed the length by asking for a recommendation in under 200 words. Thinking carried the difference, going from 14–16 tokens at `low` to 2,958–6,427 at `max` across three runs. Your numbers will depend on your prompt and model.